An evaluation harness for a crossword-construction tool should compare as many Claude models as possible on marathon sessions where old turns get condensed and recent reasoning carries over. That behavior is compaction and preserved thinking, a Messages API beta: the API summarizes earlier messages, and thinking blocks in the kept turns can still pass the model's check against the conversation.

The broadest choice is on the Claude API, Claude Models on Google Cloud (Google managed) and Microsoft Foundry (hosted on Anthropic). All three share the same nine models:

- Claude Fable 5.2 and Claude Fable 5.1
- Claude Mythos 5.2 and Claude Mythos 5.1
- Claude Opus 5.6 and Claude Opus 5.5
- Claude Sonnet 5.6 and Claude Sonnet 5.5
- Claude Haiku 5.5

Amazon Bedrock, Claude Platform on AWS and Microsoft Foundry (hosted on Azure) list fewer. The harness sends the `compact-2026-09-04` beta header.